A clinical professor in Oakland supervises students who handle both tenant cases in state court and asylum matters. Before adopting an AI tool for her clinic, she wants to know where it keeps its idea of a believable due date, and whether it covers both kinds of work.

In Claude for Law School Clinics, the legal-clinic plugin in Anthropic's claude-for-legal GitHub repository, that reference is the file `legal-clinic/references/plausibility-bands/CA.md`. It lists rough plausibility ranges, meaning windows in which a deadline would typically fall, in two tables. One covers California deadlines and the other covers federal deadlines, including the asylum one-year filing rule. The federal table is always loaded alongside any state's bands, so her state and federal matters are both covered. The ranges are rough and are not computations.